An unreachable Claude for Government gateway and settings that Claude Code cannot apply both make the command-line tool (early access) quit on launch or just after sign-in. The wording of the error separates the two cases. A prompt to check the network connection calls for verifying HTTPS access to the gateway on port 443 and relaunching. Any other wording, or a failure that keeps returning, goes to the agency's Anthropic representative. Both cases share the message `Couldn't load settings from Cloud gateway <address>`.